A parking-garage operator's Go service texts the manager "occupancy report ready" as soon as the nightly agent job reports success. The manager opens the link and finds the agent still working.

The service reacts to `deployment_run.succeeded`, a Claude Managed Agents webhook (beta). That event means the scheduled run created its session, not that the session's work is done. To follow the work, subscribe to session events such as `session.status_idled` and `session.status_terminated`, or fetch the deployment run and read its session ID. The field is `session_id`, spelled `SessionID` in the Go and C# SDKs, `sessionId` in Java and `sessionID` in PHP.

The counterpart, `deployment_run.failed`, means the scheduled run created no session. Fetching the deployment run gives the error details. Only scheduled runs emit these events.